A contractor keeps his personal coding preferences in `~/.claude/CLAUDE.md`. To separate a client's setup from his own, he sets the environment variable `CLAUDE_CONFIG_DIR`, which picks Claude Code's config folder. Afterwards, Claude Code in VS Code stops following his preferences, and a message about the file appears.

That message was added for this situation. Claude Code 2.1.349 (December 16, 2026) added a one-time notice in VS Code when `~/.claude/CLAUDE.md` no longer loads because `CLAUDE_CONFIG_DIR` is set. It tells him that the file isn't being read and that the variable is the reason.

The notice shows only once, so its absence later doesn't mean that the file loads again. If his preferences are still missing next week, he checks the variable:

```bash
echo "$CLAUDE_CONFIG_DIR"
```